**Our Claude Opus 4.1 agent is set up to force status messages during long jobs so users see activity. I figured we'd carry that over to Claude Opus 5.6 unchanged. Any objection?**

Yes, that pattern should be replaced. When you migrate Messages API code to Claude Opus 5.6, swap forced status messages for progress updates. The step is listed for three starting models: Claude Opus 4.6, Claude Opus 4.5 and Claude Opus 4.1. If making the swap changes your `system` or `tools` parameter, apply it in new conversations. Applying such a change to a conversation that is already running might require you to drop blocks that fail.